`ACTIONS_ID_TOKEN_REQUEST_TOKEN` serves as the bearer credential, and `ACTIONS_ID_TOKEN_REQUEST_URL` as the endpoint, when a GitHub Actions shell step fetches an OIDC token for Claude's Workload Identity Federation. The runner exposes both inside a job that has the `id-token: write` permission. Append the audience to the URL as a query parameter, then save the returned JSON Web Token (JWT) to a file:

```yaml
- name: Fetch GitHub OIDC token
  run: |
    curl -sS -H "Authorization: Bearer $ACTIONS_ID_TOKEN_REQUEST_TOKEN" \
      "$ACTIONS_ID_TOKEN_REQUEST_URL&audience=https://api.anthropic.com" \
      | jq -r .value > /tmp/gha-jwt
```